Nine tools make up what Claude can call to work with Microsoft Word on macOS through one marketplace extension. Four of their names end in `_document`: `create_document`, `open_document`, `save_document` and `close_document`. Four more end in `_text`: `get_document_text`, `insert_text`, `replace_text` and `format_text`. The ninth is `export_pdf`. This tool set belongs to Word (By Anthropic), an extension in the Claude plugin marketplace that uses AppleScript automation to control Word.